`setup`, `mcp-proxy` and `tunnel-client` form the complete list of services that `docker-compose.yaml` may define if a Claude Enterprise MCP tunnel is to get a no-gap change. In that Docker Compose procedure, a second project starts from the same directory so that a single host keeps serving until the first project stops. The list has no exceptions. A file that defines any further service fails the condition, and the change has to be deployed with a gap, during which the host accepts no new requests until open calls finish and the new tunnel client connects.